**Locating a member's Cowork artifacts and project files**

An administrator can't assume that a member's Cowork artifacts, scheduled tasks, and project files are in `~/Claude`. That is only the default. The member may have picked another folder, and on some computers the location is `~/Documents/Claude`. In these paths, Windows users should read `~` as `%USERPROFILE%`. The reliable method is to open Claude Desktop on the member's computer, choose **Settings > Cowork**, and note the path listed under **Cowork files**, which identifies the Cowork files folder.